# Troubleshooting: A Training-Data Privacy Request to Anthropic Did Not Go as Expected

This entry covers privacy rights requests about personal data in the material used to train Claude. It reflects Anthropic's guidance for consumer products such as Claude Free, Pro and Max, including Claude Code used from accounts on those plans.

## "I expected Anthropic to look up everything about me in its training data"

Anthropic's ability to identify training information about one specific person is limited. Part of the reason lies in how models work. A model is not a database that holds text, and after training is complete it has no access to the original training data and does not draw from it. The other part is that personal data Anthropic collects incidentally is not linked to an individual. Both conditions restrict what Anthropic can identify when it responds to a rights request.

## "Anthropic declined my request"

A refusal is possible because privacy rights are not absolute. Anthropic may turn down a request if it has a lawful reason. It might do so, for example, when there is a public interest in keeping the information available.

## "I don't think my request was handled adequately"

You have a further option outside Anthropic. Anyone who feels that Anthropic has not adequately addressed their request has the right to lodge a complaint with their local supervisory authority.